Contracts need not be read one after another in Claude Managed Agents (beta). An agent-written program, called a workflow, can put three agents on the reading at once within a single phase, or named stage, of its run. The session threads those agents work in are created by the server when the workflow needs them. Running many agents concurrently in this way is called fanning out.